A construction estimator app, written in Go, sends thick specification documents to Claude Opus 4.1 with a generous `MaxTokens` value. When the Messages API answers with a 400 error, the app tells the user to split the upload. After a trial switch to Claude Opus 5.6, that message stops appearing for the same documents.

The two models check size differently. Claude Opus 4.1 returns a 400 error when the input plus `max_tokens` exceeds the context window, unless the request carries the `model-context-window-exceeded-2025-08-26` beta header. Claude Opus 5.6 accepts the same request provided that the input alone fits. The field is `MaxTokens` in Go and C#, and `maxTokens` in Java and PHP.

On Claude Opus 5.6, a response that fills the window ends with the stop reason `model_context_window_exceeded`, so the app's "split the upload" message should also be triggered by that stop reason.